Signing in again didn't help: a developer of a gardening-advice chatbot reran `ant auth login`, hoping to move from his experiments workspace to the team's shared one, and landed in the same workspace as before.

That is how the `ant` CLI for Claude Platform behaves. It stores each sign-in under a profile, and the profile keeps its organization and workspace for later sign-ins.

He has two ways to reach another organization or workspace. The first is to sign in under a new profile. If the named profile doesn't exist, the sign-in creates it, and he selects the workspace during that first sign-in:

```bash
ant auth login --profile work
```

Naming the profile also makes it the active one. The second way is to change the existing profile's organization or workspace and then sign in again.